**Q: We're just getting started with Katana and I'm dreading typing in every product by hand. All I have is our website, a price list from a supplier and some engineering drawings. Can Claude do anything with those?**

Those three materials are exactly the ones named in the Claude marketplace listing for Katana Cloud Inventory, the inventory management software for product businesses. Under the heading "Set up fast," the listing says that Katana in Claude can build products, variants and BOMs (bills of materials) from your website, a supplier price list or engineering drawings. The listing joins these with "or," so it presents them as alternative starting points. According to that description, your existing documents serve as the input for creating the catalog records in Katana.